**Is the thinking titles beta a one-time opt-in, or does every Claude API call need it? And what's its data retention status?**

It goes on every call. Thinking titles, the short status lines that Claude streams while it reasons, are a beta feature of the Messages API, and each request that wants them has to send `thinking-display-titles-2026-12-01`. A request that sets `display` to `"titles"` but leaves out that beta header fails with a 400 error.

In the Python SDK, pass it to `client.beta.messages.stream`:

```python
betas=["thinking-display-titles-2026-12-01"],
thinking={"type": "adaptive", "display": "titles"},
```

On retention, the feature is eligible for zero data retention, with restrictions that apply to Covered Models.